For proactive monitoring, Anthropic's claude-for-legal repository has the regulatory-legal plugin, which, if installed, watches feeds and starts a gap analysis automatically once something changes. The manual counterpart does no such tracking and only runs when a user directs it at a change. It also accepts, as already known gaps, any privacy policy inconsistencies that privacy impact assessment (PIA) generation has flagged. That manual version is the reg-gap-analysis skill in the privacy-legal plugin.